**Q: Who can change the defaults Claude Tag falls back to in channels open to several Slack workspaces, and where?**

A Claude organization owner can, in Claude Tag settings at `claude.ai/admin-settings/claude-tag`. The role that matters is the owner role in the Claude organization, and the change is made on claude.ai. In a channel shared across Slack workspaces that all belong to your Claude organization, Claude Tag uses only the access and settings on the **Slack** page of those settings, so that page holds the defaults to edit. Whatever is set there applies in every workspace, not only in the shared channel that prompted the change.